A parcel-tracking assistant has a lookup tool whose schema restricts tracking numbers with a `pattern`. The developer attached sample inputs to the tool, one of them with a mistyped number. The request went through, so she took the samples to be correct.

Acceptance does not prove that. The samples are `input_examples`, the field on a Claude API tool definition that shows Claude how to call the tool. The API usually returns a 400 for an example that is invalid against the tool's `input_schema`, the JSON Schema of its inputs, but it does not do so every time. For instance, it may not check when the schema uses `pattern`.

The developer should validate each example against `input_schema` herself. A unit test that runs every entry of `input_examples` through a JSON Schema validator would have caught the mistyped tracking number before release.